# "Learn my writing style" in Claude for Outlook

"Learn my writing style" is a button under Writing style in the Settings of the Claude for Outlook add-in (Pro, Max, Team, and Enterprise plans or third-party platforms; not Free). After the user selects it and confirms, Claude reads their recent sent mail once and writes a style guide, which makes drafts match their sentence length and formality register. Answering yes when Claude asks during setup has the same effect. At no other time is sent mail read to write the guide, although Claude can still read sent messages for other tasks, such as drafting a reply.